**The duplicate is sitting idle**

Oluwaseun duplicated his Claude Code conversation, expecting the copy to open a pull request for his checkout-page work. Ten minutes later nothing has happened.

He ran `/fork` with no prompt, so the copy, a new background session, is waiting for its first instruction. He can send one from agent view, the research preview screen opened with `claude agents`: he selects the copy's row, which shows `space to send it a prompt` while it waits, and presses `Space`. Running `claude attach <id>` with the copy's session ID works too.

To have the copy start immediately next time, he passes the prompt with the command:

```text
/fork open a draft pull request with the work so far
```

This behavior assumes agent view is on; with it turned off, `/fork` starts a forked subagent.